The `--reference-audio` flag of `quickdesign video generate` is mandatory on multi-segment videos in the QuickDesign UGC video pipeline. It passes Segment 1's extracted audio to the later segments. The pipeline document warns that without it Seedance 2.0 reference-to-video picks a different voice on each call, so the cuts sound like 2-3 different people.

```bash
quickdesign video generate \
  --provider seedance \
  --reference-image <segN-ref.png> \
  --reference-audio <seg1-audio.mp3> \
  --aspect-ratio 9:16 --duration <Ns> --resolution 1080p \
  --wait -o <segN.mp4> \
  -p '<@Image1 + action + dialogue + no-music + no-subs + 9:16>'
```